A real-estate listing tool has a hand-written parser that reads Claude's response off the wire and glues the fragments together. Its bug list keeps growing, mostly around assembling pieces and reacting to failures.

For streaming error recovery on the Claude Messages API, the best practice is to rely on the SDK's built-in message accumulation and error handling capabilities. Accumulation means building the full message out of the streamed pieces. In the Python SDK, `get_final_message()` streams internally and returns the complete `Message` object, identical to what `client.messages.create()` returns:

```python
client = anthropic.Anthropic()

with client.messages.stream(
    max_tokens=1024,
    messages=[{"role": "user", "content": "Write a listing for a two-bedroom flat."}],
    model="claude-opus-5-6",
) as stream:
    message = stream.get_final_message()

for block in message.content:
    if block.type == "text":
        print(block.text)
```

If the tool wants to show text as it arrives, it iterates over `stream.text_stream` inside the same `with` block.